**Q: I run a small shop and just installed Anthropic's Small Business plugin. What does the `call-list` skill do for me?**

A: It builds your call list for the day. The `call-list` skill, part of the Small Business plugin in the GitHub repository anthropics/knowledge-work-plugins, does four things. First it runs another skill in the plugin, `lead-triage`, to rank the top five leads most worth calling. It then supplies talking points drawn from your email history with those leads, blocks time on your calendar for the calls, and drafts follow-up messages. The calendar blocks wait for your confirmation, and the follow-ups are drafts for you to approve, so nothing is booked or sent until you say so.